Selecting a specific tool through `tool_choice` works only if that tool's `allowed_callers` includes `"direct"`. Take a tool set up for programmatic tool calling on the Claude API, meaning Claude reaches it from a script in the code execution container (version `code_execution_20260120` or later), with `"direct"` absent. A request that names this tool in `tool_choice` fails with `invalid_request_error`. You can stop naming it and let Claude's script make the call, or add the missing `"direct"` value to `allowed_callers`.